**What Claude Fable 5.1 and Claude Mythos 5.1 can read after a switch**

Claude Fable 5.1 and Claude Mythos 5.1 pick up earlier reasoning from thinking blocks written by Fable 5.1, Mythos 5.1, Fable 5, Mythos 5, Opus 5.5, and Opus 5. Six models' blocks are closed to them: Fable 5.2, Mythos 5.2, Opus 5.6, Sonnet 5.6, Sonnet 5.5, and Haiku 5.5. Like all Claude models, the pair also reads blocks from Opus 4.8, Sonnet 5, Haiku 4.5, and earlier Opus, Sonnet, and Haiku models.